"Send me what you need from the vault, in one message," says the cloud administrator at a plumbing-supply wholesaler. The developer of the company's quote-drafting tool has to list the exact Azure details required to register the company's encryption key with Claude Platform.

Three values do it for a customer-managed encryption key (CMEK) in Azure Key Vault: the vault URI, the key name, and the vault's tenant ID. They go into `provider_config` next to `"type": "azure"` when the Admin API creates the external key. In the Python SDK:

```python
client = anthropic.Anthropic()

external_key = client.organization.external_keys.create(
    display_name="quote-tool-key",
    geo="us",
    provider_config={
        "type": "azure",
        "vault_uri": "https://<your-vault-name>.vault.azure.net/",
        "key_name": "<your-key-name>",
        "tenant_id": "<your-tenant-id>",
    },
)
```

The display name is the developer's own choice. The response's `id`, shaped like `ekey_<id>`, feeds the validate and attach calls that follow.